Three tickets with the same title, "fix Claude in our channel," reached a developer at a ski-resort operator. The lift-maintenance crew wanted Claude silent, the events team had tangled its options and wanted a clean slate without losing history, and the closed summer-camp channel needed everything gone.

Claude Tag has a separate operation for each. To keep Claude out of the crew's Slack channel, the developer changes the channel's settings to turn Claude off. A channel reset fits the events team, since it clears settings while sessions and memory stay. Only the summer-camp channel calls for removal, which deletes settings, sessions, and memory and can't be undone. Memory here means what Claude keeps about a channel between sessions. The Claude Tag API is in beta and available to Claude Enterprise organizations only.